Until now, a web-accessibility checker has worked by having its developer paste repository files into each prompt. She would prefer that the agent fetch what it needs from GitHub.

An agent in Claude Managed Agents (beta) gets such tools from an MCP server declared in its definition. Two entries work together. One in `mcp_servers` describes the server with `"type": "url"`, a `name` and a `url`. One in `tools`, of type `mcp_toolset`, points to that server through `mcp_server_name`, which repeats the name. In Python:

```python
research_agent = client.beta.agents.create(
    name="researcher",
    model="claude-haiku-5-5",
    mcp_servers=[
        {"type": "url", "name": "github", "url": "https://api.githubcopilot.com/mcp/"},
    ],
    tools=[{"type": "mcp_toolset", "mcp_server_name": "github"}],
)
```

The string `"github"` appears in both places. The declaration covers this agent's definition only. Authentication is separate: the GitHub credential lives in a vault, supplied through `vault_ids` when the session is created.